The head of research operations at a family office is asked whether the team can look up funds, deals and the people behind them without leaving Claude, and who qualifies to do so. PitchBook Premium, listed in the Claude marketplace, answers both questions. It is for PitchBook clients, and it is powered by PitchBook's MCP (Model Context Protocol) server. Through it, clients can search and analyze firms, deals, funds and key players within their AI workflows. PitchBook says this unlocks "trusted insights for confident decisions, actionable intelligence, and market benchmarking." If the family office is a PitchBook client, he can go to claude.com/marketplace/plugins/pitchbook and select "Add to Claude."